MCP tool search is on by default from Claude Desktop 1.49585.0 on Claude API, Google Cloud's Agent Platform, Amazon Bedrock, and Amazon Bedrock Mantle deployments of Claude Desktop on 3P that have no custom base URL. The `toolSearchEnabled` key isn't needed there, and these versions leave Claude Code's experimental beta features on for those providers. Earlier app versions have tool search off by default for the same providers, and `toolSearchEnabled` turns it on.